`relaunchEnforcementHours` stopped delaying the restart dialog in one case with Claude Desktop v3.1623.0 (2026-10-20) for third-party (3P) deployments. The case has three conditions: a device-management profile sets more than the app-behavior keys, it applies for the first time, and the app is running on a user's own saved configuration. The dialog then appears right away instead of after those hours.